# Questions and answers on the Zoom plugin's RTMS reference

**What is `zoom-rtms`?**
It is a reference skill for Zoom Realtime Media Streams (RTMS) in the partner-built Zoom plugin, kept in the GitHub repository anthropics/knowledge-work-plugins at `partner-built/zoom-plugin/skills/rtms/SKILL.md`. It applies after routing to a live-media workflow that handles real-time audio, video, chat, transcripts, screen share or contact-center voice streams.

**Is it meant to be invoked by the user?**
No, it is set to `user-invocable: false`. Its listed triggers include "rtms", "real-time media", "live transcript", "raw audio", "websocket media" and "contact center voice media". The skill says to prefer `build-zoom-bot` first and to consult `zoom-rtms` afterward for stream types, capabilities and constraints specific to RTMS implementation.

**How does RTMS announce a Video SDK session?**
The webhook events are `session.rtms_started` and `session.rtms_stopped`. The payload identifies the session by `session_id`, and the app type is a Video SDK App.

**Does Zoom Contact Center Voice need a different transport?**
It does not. The product has its own RTMS/ZCC Voice event family and product-specific stream and session identifiers, and its app type is a Contact Center or approved RTMS integration. After connection, though, the core signaling and media socket model is common to all the products, so the skill treats it as the same transport model.

**Which formats carry visual media?**
Video and screen share are each delivered as H.264, JPG or PNG. The skill lists recording, AI vision, thumbnails and active participant selection as uses for video, and content capture and slide extraction as uses for screen share.